**Checking a machine before building an MCP chatbot client in Python**

Python 3.10 is too old, and so is any Python MCP SDK release before 2.4.0. A machine is ready once it has Python 3.11 or newer, SDK 2.4.0 or newer, and the most recent release of `uv` installed. All three of Linux, Windows and macOS qualify as the operating system. These are the conditions set by the Python track of "Build an MCP client", the Model Context Protocol (MCP) tutorial in docs version 2026-07-28.